**What decides a Claude API organization's rate limit?**

When a developer asks why their organization's rate limit on the Claude API is set where it is, the answer lies in one value: the usage tier. Rate limits follow from that tier, which an organization can look up at Settings > Limits. Questions about a limit that feels too low are therefore questions about the tier, unless the organization wants custom rate limits, which are handled by Anthropic's Sales team.